A fitness coach ordering a multi-part promo through Claude wants to know where she gets a say before the credits are spent.

The QuickDesign CLI skill, which drives the `quickdesign` command-line tool from a Claude session, lays out four steps for multi-segment video:

1. Claude presents a plan summary, and she approves it.
2. Claude renders segment 1 only.
3. Claude puts segment 1's video URL in the chat and calls `AskUserQuestion`, a tool that offers structured choices, with three options: "Looks good — render Segs 2..N" (recommended if segment 1 is clean), "Re-render Seg 1" (adjusting the prompt, reference or duration), and "Cancel the multi-segment plan".
4. Only on "Looks good" does Claude render segments 2..N in parallel, using the audio extracted from segment 1.

Later segments inherit segment 1's voice, so a flaw has to be caught at step 3.